Errors that aren't stops form their own category in Claude Managed Agents (beta) sessions with async tools. At such an error, the server ends the thread's scripts and closes their calls, even calls that wait on you. To close a call, it writes a result with `is_error` set to `true` (`isError` in Java and PHP, `IsError` in C# and Go). A stop, such as a refusal or a `billing_error`, usually behaves differently: after most stops, the agent's scripts stay open.